Mei runs a Model Context Protocol (MCP) server that offers prompts to a marketing team and returns long lists page by page. She invented her own error numbers for a prompt that doesn't exist and for a stale page marker, and client authors keep asking what they mean.

MCP 2026-07-28 covers both with `InvalidParamsError`, JSON-RPC code `-32602`, which is also used for tools. For prompts, it is returned for an unknown prompt name or for missing required arguments:

```json
{ "code": -32602, "message": "Unknown prompt: invalid_prompt_name" }
```

For pagination, it is returned for invalid or expired cursor values. A cursor is the opaque token that represents the current pagination position.

```json
{ "code": -32602, "message": "Invalid cursor" }
```

Mei replaces her custom numbers with `-32602` and uses `message` to name the specific problem.